Anthropic's approval of a customer isn't enough alone to put that customer's Claude requests under a vendor's zero data retention. The vendor has to meet two conditions: it must have Legacy zero data retention (Legacy ZDR), and it must have finished its own steps with Anthropic. Even when both hold, requests made under the Cyber Verification Program aren't covered. These limits belong to the data retention exemption, which a company seeks by applying from the vendor's link and which concerns Covered Models, those that require data retention.